The tool names `search_trademark` and `get_clearance_report` belong to a Claude marketplace listing for trademark clearance work, which involves searching registries for conflicts with a mark. Together they make up the set of two tools that Claude gains from the connection to Haloo. The listing that supplies them is called Haloo Trademark Clearance.